**Launching the TypeScript client against Python and Node.js servers**

Dmitri teaches an evening coding class. Half of his students wrote their tool servers in Python and half in Node.js, and he wants one chatbot to try them all. The TypeScript client from the Model Context Protocol (MCP) tutorial "Build an MCP client" fits, since it takes the command that starts the server as its arguments.

The client has to be built first:

```bash
npm run build
```

Each run then supplies the server's start command after `node build/index.js`:

```bash
# Python server
node build/index.js uv --directory /path/to/server run server.py

# Node.js server
node build/index.js node /path/to/build/index.js
```

The arguments are a whole command, including `uv` or `node`, and not only a file path. In the Node.js line, the first `build/index.js` is the client and the second is the student's MCP server.